The `month-end-prep` skill in Anthropic's small-business plugin carries a blunt warning: "QuickBooks summary fields lie." It gives two cases. The accounts payable (AP) aging summary nets vendor credits into its buckets and can show a negative overdue figure. The profit and loss (P&L) summary can report expenses as zero against real rows. The skill instructs Claude to read `../../shared/quickbooks-report-traps.md` before quoting any total from a QuickBooks summary object, and to total the rows or use the detail call instead.